A developer connected to a machine over SSH, or using Linux without a display, may need to complete a sign-in to the organization's gateway through its identity provider. Claude Code 2.1.335, released on December 3, 2026, added a way to finish that sign-in in both cases. The place to do it is the `/login` slash command.